**Postmortem exercise: `429` errors on launch morning, with fast mode tokens to spare**

*Background.* An organization in the Build usage tier ran a code-explanation feature on Claude Fable 5.2 through the Messages API. It enabled fast mode, the premium option for higher output tokens per second, by setting `speed: "fast"`. No access request was needed, because Claude Fable 5.2, Claude Mythos 5.2 and Claude Opus 5.5 come with a default fast mode rate limit in the Start, Build and Scale tiers. The Evaluation tier is the exception: organizations there must move to one of those three tiers first.

*What happened.* Fast mode traffic jumped from a trickle to full production volume within minutes, and some requests failed with `429`.

*First theory: the standard rate limit.* This was the wrong counter. Fast mode draws on a dedicated rate limit that is separate from standard rate limits. Exceeding it yields a `429` with a `retry-after` header stating when capacity is available.

*Second theory: the fast mode rate limit.* The team read the response headers. Both `anthropic-fast-input-tokens-remaining` and `anthropic-fast-output-tokens-remaining` showed plenty left. The per-minute maximums in `anthropic-fast-input-tokens-limit` and `anthropic-fast-output-tokens-limit` were far above actual use, and they matched the Rate limits page in the Claude Console. The reset times, `anthropic-fast-input-tokens-reset` and `anthropic-fast-output-tokens-reset`, therefore explained nothing.

*Cause.* Fast mode also has its own ramp limits. A sharp increase in fast mode usage can trigger `429` errors while an organization is still under its fast mode rate limit.

*Action items.* Avoid sharp jumps in fast mode traffic at the next launch, log all six `anthropic-fast-*` headers, and add ramp limits to the list of suspects for any fast mode `429`.